**Out-of-range browser inputs reach your code unchecked**

A `zoom` call whose `region` extends past the viewport can pass through the Claude API, because bounds on inputs and conventions for outputs are told to Claude without being enforced. Validation therefore falls to your executor, the application code performing each call, and it includes comparing coordinates with your viewport. What you can expect is that `input` holds exactly the member's listed parameters and that an omitted optional `tab_id` means the active tab. These rules govern member calls of the browser use tool, `browser_toolset_20260801`. An example `zoom` input:

```json
{ "region": [0, 0, 400, 300] }
```